Two developers on Rahul's platform team sat behind the same broken network connection. One saw a warning that the company's settings had failed to load, and the other saw nothing on screen. Rahul suspects that the quiet machine somehow got through.

The Claude Code version may explain the difference. Before v2.1.248, Claude Code reported a failed fetch of server-managed settings, the organization settings it retrieves from the server, only in the debug log. From v2.1.248 on, the failure appears as the "Remote managed settings failed to load" warning in interactive sessions. On an install older than v2.1.248, silence doesn't show that the fetch succeeded, so Rahul should look in that machine's debug log for the failure before concluding that the settings loaded.